**Why does Cowork show an "Update required" message about Code?**

*Asked by a puzzled member:* I was using Cowork in Claude Desktop, not coding at all, and a dialog popped up mentioning Code and telling me to update. Did I open the wrong thing?

You didn't. In a Claude Enterprise organization with the HIPAA configuration, anyone on a Claude Desktop version older than the minimum sees the **Update required** dialog. Its text names Code, but it appears in Cowork as well. The configuration requires Claude Desktop v2.19675.0 or later, and Anthropic raises that minimum over time. If automatic updates are on, the dialog includes an **Update now** button you can use. If your administrator turned automatic updates off, the dialog may tell you to ask them instead.